**Keeping exact wording, or carrying on while a summary is written**

An application that summarizes long Claude conversations may need the latest exchanges left verbatim, or may need the chat to keep moving during summarization. On-demand compaction (in beta on the Messages API with the `compact-2026-09-04` header) has a variant for each need. Verbatim retention of the final turns is called compaction that keeps recent turns, and continuing during summarization is called compaction in the background. Both can be used together. Developers who return thinking blocks to the API under either one must also account for compaction and preserved thinking.